To hand the Claude Tag setup of one Slack channel to a non-Owner on the Enterprise plan, start by confirming that it's a public or private channel. An Owner, or a Claude Tag admin with **Identity & Access** at **Can manage**, goes to **Claude's access > Channels** and opens that channel's page. When the channel isn't shown, Claude must first be added to it in Slack. The people or groups who become channel managers are then chosen through **Add managers** in the page header.